**How to pick an environment for your first Claude Managed Agents project**

An environment decides where an agent's tools and code execute: in a container that Anthropic runs (a cloud environment) or on machines that you run (a self-hosted sandbox). These steps get a newcomer to a sound choice.

1. **Confirm that the feature is available to you.** Claude Managed Agents is in beta on four platforms: the Claude API, Amazon Bedrock, Claude Platform on AWS, and Claude Models on Google Cloud (Anthropic managed). Its beta header is `managed-agents-2026-04-01`. On Amazon Bedrock, AWS operates the service and the setup follows AWS's documentation.

2. **Know how sessions are stored.** A session is a stateful resource, and its transcript stays until you delete it. The feature isn't eligible for zero data retention (ZDR); the one exception is self-hosted Managed Agents under Legacy ZDR.

3. **Define the agent without worrying about the environment.** Model, prompt, and tools all belong to the agent. None of them is set on the environment, so the definition you write now is the same one you would use with a self-hosted sandbox.

4. **Take the default.** The cloud environment is the recommended place to begin if you are new or undecided, and it is what the Managed Agents quickstart uses. You have nothing to host.

5. **Make the two choices that a cloud environment leaves to you.** Set its network rules, and list any extra packages to install. Anthropic gives each session a fresh Linux container of its own, with common languages, databases, and utilities in place.

6. **Revisit the decision for one reason only.** A self-hosted sandbox is the right choice only if tools must run on infrastructure you control.